"The admin says my access is ready, but nobody sent me a key," writes a new hire working on a marathon organizer's race-recap generator. The company federates AWS access through its corporate login, so she should not be waiting for a key.

Her administrator configured an IAM assumed role for Claude in Amazon Bedrock, the Messages API on the `bedrock-mantle` endpoint. On that path the developer's side has three steps in order. She authenticates through the corporate identity provider. She then assumes the IAM role. AWS STS issues temporary credentials, and she signs her requests with them.

The credentials are temporary and the session has a ceiling of 12 hours, so a session opened on race morning is over by the next day, and she authenticates and assumes the role again. The models she can call are those whose ARNs the role's permissions policy allows for `bedrock-mantle:CreateInference`.